**Which inputs should the submit button require?**

While adding validation to an internal form, a front-end developer at an event-ticketing company has to decide which boxes staff must fill in before answering Anthropic about flagged chatbot messages.

The form feeds a response request in the Safety Cases API, a beta part of the Compliance API. Three fields matter:

- `determination` is always required. It is `violation` or `no_violation`, and it judges the Safety Case as a whole.
- `policy_categories` is required when the determination is `violation`.
- `verdicts`, which judges messages separately, is optional.

The form needs a mandatory two-way choice, a category picker that becomes mandatory when staff choose `violation`, and a per-message table that can stay empty. Because a response closes the Safety Case and can't be changed later, the developer also adds a confirmation step before submission.